**Q: I'd like my Linux client to join a Zoom Video SDK session muted and with video off. Where do those starting states go?**

A: They go in `ZoomVideoSDKSessionContext`, the struct that `joinSession` takes in the C++ Zoom Video SDK for Linux. It contains a `videoOption` of type `ZoomVideoSDKVideoOption` and an `audioOption` of type `ZoomVideoSDKAudioOption`:

```cpp
struct ZoomVideoSDKVideoOption {
    bool localVideoOn;                   // Start with video on
};

struct ZoomVideoSDKAudioOption {
    bool connect;                        // Connect to audio
    bool mute;                           // Start muted
};
```

`localVideoOn` controls whether you start with video on, `connect` controls whether you connect to audio, and `mute` controls whether you start muted. For your case, set `videoOption.localVideoOn` to false and `audioOption.mute` to true.